**Doesn't `load()` have to return exactly the bytes I stored?**

*I've always assumed a session store must round-trip entries byte for byte. By that rule, the Postgres `jsonb` example in the Claude Agent SDK breaks the interface, right?*

That assumption is stricter than the real rule. In the Claude Agent SDK, the `SessionStore` contract, which every transcript store adapter must satisfy, requires `load()` to return entries that are *deep-equal* to what was stored, meaning the same keys and values. They do not need to be *byte-equal*. The SDK never byte-compares stored entries. The key reordering that Postgres `jsonb` performs in the Python reference adapter `PostgresSessionStore` is therefore explicitly allowed, and that adapter passes the full conformance suite run by `run_session_store_conformance`.